A developer at an appliance retailer added one line to a support bot, hoping to pay less for the product manual it resends. She ran a single test question, saw no saving, and assumed that the change had failed.

Her line turned on prompt caching, the Claude API feature that lowers the price of repeated context:

```python
response = client.messages.create(
    model="claude-opus-5-6",
    max_tokens=16000,
    cache_control={"type": "ephemeral"},
    system=manual_text,
    messages=[{"role": "user", "content": "Summarize the key points"}]
)
```

One test of this Python SDK call cannot show the benefit, because the first request gets no discount. The saving appears on subsequent requests, which pay much less for the cached portion. A fair test therefore repeats the request and looks at the later calls. The price of a cache read differs by model, so her budget should use the rate for the model she actually calls.